**Q: How can my code tell whether a file in the Claude Files API is going to expire? I was going to check whether the expiry field exists on the object.**

Check the value instead. The field is `expires_at`, and its behavior depends on how you call the API. Through `client.files` with no beta header (TypeScript SDK 0.119.0 or later), `expires_at` is `null` for a file with no expiry. With `uploaded` as the result of `client.files.upload`:

```typescript
if (uploaded.expires_at === null) {
  console.log("No expiry");
} else {
  console.log(`Expires at: ${uploaded.expires_at}`);
}
```

A presence check matches the older behavior: requests that send the `files-api-2025-04-14` beta header get `expires_at` back only when an expiry is set. Use the no-header path for new code.